A software developer finishes a tool that reads documents for one department, then receives nearly the same request from a second department. He wonders whether to write another one-off or to rebuild the first so both can share it.

MVB Bank faced that choice, according to Anthropic's MVB Bank case study. Its first "digital worker," the bank's term for an automation that takes on routine manual work, was built for loan operations as a standalone tool for a single process. The team then found that about 80% of the technical work is the same from one process to the next. It rebuilt its document-reading digital worker on Claude so that it could be reused and governed the same way wherever it runs. Because reading the document, the hardest step, is already built and governed, each new process at MVB starts from a worker the bank trusts.